Claude's personality proved decisive when Lyft selected a model for its AI customer support assistant, according to Anthropic's case study. Lyft needed an AI that felt like Lyft, which meant confident and capable but also warm and genuine. The team was determined not to build what Elyse Hovanesian, Lyft's Product Lead for AI in Support, called "a dreadful chatbot that no one wants to interact with."